**Search is listed as supported, yet the request is refused**

At a market research firm, Leila asks Claude to look things up online. The model's entry says it can, but her request is rejected.

In the Claude Models API (`GET /v1/models`), `capabilities.server_tools` covers the web search and code execution server tools, and its flags have limits:

- The overall `supported` is true when the model supports at least one of the two tools.
- `web_search` and `code_execution` are each true when at least one version of that tool is supported, not necessarily every version.
- A supported tool can still be rejected for an organization, for example when an admin has turned web search off.

Leila first reads `server_tools.web_search.supported`, because the overall flag could be true on account of code execution alone. Next she considers whether the tool version she sends is one the model supports, and she asks her admin whether web search is turned off.